**Q: I combine `addPlugins` with `holdOnCacheImpact` in the TypeScript Agent SDK. If the result says `held: true`, are my new folders queued so that a plain `reloadPlugins()` picks them up?**

They aren't queued. `holdOnCacheImpact` holds back a reload that would invalidate the conversation's prompt cache, and `held: true` means the reload wasn't applied and the folders weren't added. To add them regardless, call again with the same `addPlugins` list and drop `holdOnCacheImpact`:

```typescript
// q is the Query object that query() returned
const first = await q.reloadPlugins({
  addPlugins: [{ type: "local", path: "/opt/my-app/plugins/reports" }],
  holdOnCacheImpact: true
});

if (first.held === true) {
  await q.reloadPlugins({
    addPlugins: [{ type: "local", path: "/opt/my-app/plugins/reports" }]
  });
}
```

Before deciding, you can read `cache_impact` on the held result to see what applying would change. `addPlugins` needs Agent SDK v0.3.301 or later and Claude Code v2.1.301 or later.